# Where Claude's tool search tool runs, and how it handles data

The tool search tool lets Claude discover tools from a large catalog and load them only when needed. Its availability depends on both the platform and the API in use.

**Platforms.** Tool search is offered on the Claude API, Amazon Bedrock, Claude Platform on AWS, Microsoft Foundry and Claude Models on Google Cloud. On Google Cloud, both the Anthropic managed and the Google managed offerings have it. One platform has a condition attached: on Amazon Bedrock (`bedrock-runtime`), requests must go through the InvokeModel API, because the Converse API doesn't provide tool search.

**APIs.** The Messages API at `/v1/messages` supports the tool, and requests submitted through the Message Batches API can include it too. Managed Agents is the exception, as tool search is not available there.

**Data handling.** Anthropic runs tool search as a server-side tool. On each call, the tool definitions in the request are searched in memory, and nothing is stored once the response is done. The feature is eligible for zero data retention, with restrictions that apply to Covered Models. It is not eligible under HIPAA. The two statuses are separate, so the zero data retention status shouldn't be read as HIPAA eligibility.

**Usage reporting.** Although it is a server tool, tool search has no meter of its own. A developer who inspects `usage.server_tool_use` will find no entry for it. What does get counted is the loaded definitions: once a search places them in context, they are input tokens like those of any ordinary tool definition.